Mid-conversation model changes do not force a Claude API harness to add and remove its preserved-thinking setting at each hop. The test is per route: for every model the conversation may reach, is the setting accepted with the `thinking` type being sent? For models that check replayed thinking against history, that type is `adaptive`, and `enabled` on Claude Fable 5.2 would be a 400. If all models pass and the requests carry the beta header `thinking-binding-controls-2026-08-01`, the harness may keep `block_binding` across the switch.